**Claude Code, Bedrock, company gateway. Which env vars?**

Three variables, assuming your gateway team specifically named Amazon Bedrock as the provider behind the LLM gateway (the proxy your organization runs). Put your gateway's address in the first one. In Bash or Zsh:

```bash
export ANTHROPIC_BEDROCK_BASE_URL=https://llm-gateway.example.com/bedrock
export CLAUDE_CODE_SKIP_BEDROCK_AUTH=1
export CLAUDE_CODE_USE_BEDROCK=1
```

In PowerShell:

```powershell
$env:ANTHROPIC_BEDROCK_BASE_URL = "https://llm-gateway.example.com/bedrock"
$env:CLAUDE_CODE_SKIP_BEDROCK_AUTH = "1"
$env:CLAUDE_CODE_USE_BEDROCK = "1"
```

`ANTHROPIC_BEDROCK_BASE_URL` takes the place of `ANTHROPIC_BASE_URL`. The skip-auth line keeps Claude Code from signing requests with AWS credentials, which the gateway holds. If the gateway issues its own token, add `ANTHROPIC_AUTH_TOKEN` and make sure `AWS_BEARER_TOKEN_BEDROCK` is unset, because that key would otherwise be sent in the token's place.